**When a Haiku migration needs a code execution upgrade**

Check the date suffix on the code execution tool before sending Messages API requests to Claude Haiku 5.5. If code carried over from Claude Haiku 3 or Claude Haiku 3.5 shows `20250522`, it is using the Python-only version, `code_execution_20250522`, and that version has to be replaced. The versions that Claude Haiku 5.5 accepts begin with the one below and include those that follow it:

```text
code_execution_20250825
```